An agent built on the Claude Messages API often has a retrieved document or a tool's output to hand to Claude in the middle of a task. Such material, like any third-party content, goes in a `tool_result` block. Only words from the end user of that same conversation are suitable for relaying through the system role, that is, through a mid-conversation system message written as `{"role": "system"}` in `messages`.